**How to find and cancel a Message Batch in the Claude API**

A Message Batch is a group of Message creation requests submitted to the Claude API in one call. If a batch was sent by mistake, it can be canceled, provided that its processing has not yet ended.

**1. Find the batch.** Call the List Message Batches endpoint:

```http
GET /v1/messages/batches
```

This lists every Message Batch within the Workspace. The order runs from the most recently created batch to older ones, so the latest batch created in that Workspace appears first.

**2. Send the cancellation.** Put the batch's identifier in place of `{message_batch_id}` and call the Cancel a Message Batch endpoint:

```http
POST /v1/messages/batches/{message_batch_id}/cancel
```

The call can be made at any point up to the end of processing.

**3. Allow for the `canceling` state.** Starting a cancellation moves the batch into a state named `canceling`. While the batch is in that state, the system may finish requests that are already in progress and cannot be interrupted, and it finalizes the cancellation afterward. Some requests in the batch may therefore still complete after the cancel call has been sent.

**4. Check on the batch.** The Retrieve a Message Batch endpoint is idempotent and can be used to poll for Message Batch completion:

```http
GET /v1/messages/batches/{message_batch_id}
```